**Q: I assumed that every time I use voice mode in the Claude app, Anthropic stores the recording. Is that true?**

By default, it isn't. Anthropic doesn't keep the audio of your voice conversations with Claude. What you say is turned into text, the recording is then deleted, and the transcript goes into your chat history the same way a typed chat does. So the conversation is saved, but as text.

Audio is kept only if you decide to share it. People on the Free, Pro, Max, and Ultra plans have the option of sharing their voice recordings with Anthropic to help improve both voice mode and dictation, the feature that turns speech into typed prompts.